**`--tools` in the Claude Code CLI**

`--tools` limits which built-in tools Claude can use in a Claude Code session that runs on the machine where you start it. It takes three kinds of value: `""` disables every built-in tool, `"default"` selects the default set, and a list of names selects those tools.

```bash
claude --tools "Bash,Edit,Read"
```

MCP tools are outside its reach, and denying them takes `--disallowedTools "mcp__*"`. The `EndConversation` tool stays for as long as any other tool remains.